# How to Turn On Claude Cowork and Cloud Sessions for Your Organization

These steps are for Team and Enterprise organizations where members see **Chat** and **Cowork** as separate options (the legacy setup). There are two switches: one for Cowork itself and one for sessions that run remotely.

## Step 1: Check the main Cowork switch

Cowork starts out on, so you may have nothing to change. If your organization has enabled HIPAA, it starts out off.

1. Sign in to Claude with the Owner or Primary Owner role.
2. Open **Organization settings > Cowork**.
3. Under **Cowork**, set **Enable for your organization** to on or off.

The toggle covers the entire organization. To give Cowork to particular teams only, Enterprise plans can use groups and custom roles.

## Step 2: Set the cloud switch

Remote sessions are governed separately by **Cowork in the cloud**, found on the same **Organization settings > Cowork** page.

- On a Team plan it is on by default, and an owner can switch it off at any time.
- On an Enterprise plan it is off by default, so an owner has to turn it on.

If HIPAA is enabled for your organization, read *Unified Claude Coverage for HIPAA customers* to learn whether Cowork in the cloud is available to you.

## Step 3 (Enterprise): Review custom roles

Turning on **Cowork in the cloud** reaches every member whose role is User, Admin, Owner, or Primary Owner. It doesn't automatically reach members whose role is set to **Custom**. Those members get cloud sessions only if one of their custom roles includes the Cowork in the cloud capability, so check those roles if the members are meant to have access.